**Rolling out a faster retry to a whole team**

Amara manages workstations for forty data engineers who use Claude Code through a Claude apps gateway. She wants stalled streaming requests retried after a minute, and she would rather not ask each person to edit a shell profile.

The variable she needs is `CLAUDE_STREAM_FIRST_BYTE_TIMEOUT_MS`, which limits how long the first attempt waits for response headers. It takes a positive whole number of milliseconds and can be set in a gateway policy's `env` block or in a developer's shell. She tests 60 seconds locally:

```bash
export CLAUDE_STREAM_FIRST_BYTE_TIMEOUT_MS=60000
```

Then she puts the value in the policy's `env` block. Developers' machines need Claude Code v2.1.307 or later.

A colleague suggests five seconds. Amara declines, because the value must stay above the gateway's longest time to first byte. Otherwise Claude Code can abort and re-send healthy requests whose headers simply take longer.